**If the agent signs up for an account somewhere, whose action is that?**

*I'm building a price-research agent on Claude Managed Agents with full internet access, and I'd been thinking of it as a separate party doing its own thing.*

Think of it as acting for you. An agent in Claude Managed Agents (beta) running with `unrestricted` networking, the mode in which sandbox code can reach any host except those on a general safety blocklist, acts on the developer's behalf.

Two consequences matter for a research agent. Its actions can violate the terms of service of a site it visits, and it can create accounts and records on that site. The safety blocklist does not limit what the agent does on sites it can reach. If you can name the sites ahead of time, `limited` networking with those hosts in `allowed_hosts` lowers the risk.